An epidemiologist named Hye-jin has three doubts about using AI. She wants statistical help on a dataset she would rather not hand over. She distrusts answers that arrive as a bare number with no working shown. And she would like to delegate a long routine job but has no way to know whether the output is sound.

The Claude Academy course AI Fluency for Scientists (beta) states three learning outcomes that match these doubts. By the end, a learner can get help analyzing sensitive data without sharing the data. A learner can ask for answers that can be checked, with the code, assumptions and sources shown. Finally, a learner can hand off a whole workflow and test whether the result can be trusted.